Dmitri, a paralegal, knows how he learns. Watching someone explain an idea helps it land, but he forgets it unless he can also read through it afterward. With other training he has resorted to pausing recordings and typing up his own notes so that he has text to study.

Claude 101, the Claude Academy course about Anthropic's AI assistant Claude, provides both formats. Every lesson includes a video that brings the concepts to life and a written lesson for continuing to work through the ideas. Dmitri can watch the video first, then move to the written lesson and go over the same ideas there. The pairing holds for each lesson in the course, so he can keep the same watch-then-read routine from start to finish.